`group_by[]=rbac_group_id` on the Claude API's beta Get Connector Usage endpoint breaks usage out per RBAC (role-based access control) group. A user is attributed to every group they held at any point during each covered UTC day. As a result the grouped rows are not an exclusive partition, and they can sum above org-level totals. The endpoint requires a Claude Enterprise plan and a `read:analytics` API key.

```
GET /v1/organizations/analytics/connectors?date=2026-03-02&group_by[]=rbac_group_id
```